A freelance translator named Idris has watched a colleague let Claude click through a client's web portal. He would like the same help, but he isn't on a paid Claude plan, and he wonders whether he would be locked into one particular model.

What his colleague uses is Claude in Chrome, the browser extension that lets Claude read, click, and navigate websites. It is available on paid plans: Pro, Max, Ultra, Team, and Enterprise. Idris needs one of those five plans, and on them the extension can be used in the Chrome side panel, Claude Cowork, and Claude Code.

His worry about models is unfounded, because Claude in Chrome is available on all public Claude models. The extension acts on websites on his behalf and remains risky despite Anthropic's safety classifiers.